The `credentials` block under `inference` tells a self-hosted Claude Managed Agents server on the `gateway` provider where to find a model gateway's one long-lived key and how to send it:

```yaml
inference:
  credentials:
    supplier: env
    env: { var: LLM_GATEWAY_KEY }
    send_as: { header: x-api-key }
```

`var` holds the name of an environment variable, never the key's value. `send_as` names the header that carries the key, here `x-api-key`. Drop that line and the server sends `Authorization: Bearer <key>`.